`created_at` and `updated_at` are read-only RFC 3339 timestamps on `anthropic_beta_memory_store`, the Anthropic Terraform provider's resource for a container of agent memories. The first records when the store was created and the second when it was last changed. `updated_at` moves when the store's `name`, `description` or `metadata` changes, and also when the store is archived. Changes to the store's memories leave it as it was.